`gcloud auth application-default print-access-token` supplies the credential in the Create External Key example for Google Cloud (Anthropic managed). Its output, a Google access token, is placed in the `Authorization` header as a Bearer token when creating an external key config. The request carries two other headers, the JSON content type and the API version `2026-10-21`.

```bash
-H 'Content-Type: application/json' \
-H 'anthropic-version: 2026-10-21' \
-H "Authorization: Bearer $(gcloud auth application-default print-access-token)"
```